`/write-query`, the skill in Anthropic's Data Analyst plugin that writes SQL from a description, gives users four tips. Mention the SQL dialect upfront to get the right syntax immediately. Include table names if they are known; otherwise Claude will help find them. Specify whether the query must be idempotent, meaning safe to re-run, or is one-time. For recurring queries, say whether the query should be parameterized for date ranges.